**Q: I want Claude Code to tidy up one field that users type into an MCP server's form. I assume whatever my hook returns gets merged into their answers?**

It isn't merged. In an `ElicitationResult` hook, which runs after the user responds and before the MCP server gets the response, you change values by exiting 0 and returning `"action": "accept"` with new values in `content`. This output sends `alice@example.com` where the user submitted `alice`:

```json
{
  "hookSpecificOutput": {
    "hookEventName": "ElicitationResult",
    "action": "accept",
    "content": {
      "username": "alice@example.com"
    }
  }
}
```

Your `content` object replaces all of the user's values, so copy in the fields you aren't changing as well. Also confirm that the input's `action` is `accept` first, since the hook runs on declines and cancels too.